A film festival receives 600 submission synopses and needs each one tagged by genre, length and premiere status. Its developer considers having the lead agent hand them to helpers a few at a time.

Work of this shape suits a dynamic workflow run in a Claude Managed Agents multiagent session (beta). A run handles work with many pieces better than a roster, the coordinator's list of agents it spawns individually, and a session allows at most 25 child threads. Typical workflow jobs are reviewing hundreds of documents, cross-checking many sources, and repeating the same step across many items. Tagging synopses is the third kind.

Workflows are on by default for the `multiagent_20261001` type; writing `"workflows": {"type": "enabled"}` makes that explicit. The coordinator's `system` prompt names the trigger: "When given a folder of synopses, start a workflow run that tags each one." The session should also be given a budget.